About two and a half hours is the time to set aside for Claude Academy's training on the five Claude Enterprise rollout decisions. That time is spread over fourteen lessons, with a single quiz included and a completion badge on offer. The course with this format is titled "Deploying Claude Enterprise with Confidence: The five decisions that shape your rollout."